A developer who sees `zoom-mcp:recordings_list` or `zoom-docs-mcp:create_file_with_content` in an MCP client's interface is looking at a namespaced label, which some clients apply by prefixing the server name. The name that counts is the raw one the server reports, such as `recordings_list`. This rule comes from the tool reference for the bundled Zoom MCP servers in the Zoom plugin (`partner-built/zoom-plugin` in anthropics/knowledge-work-plugins on GitHub), which draws on the documented and observed tool surfaces of `https://mcp-us.zoom.us/mcp/zoom/streamable` and `https://mcp.zoom.us/mcp/docs/streamable`.